## Getting Claude Code telemetry into your own collector

An organization that wants metrics and logs from developers' Claude Code terminal sessions can receive them at its own OpenTelemetry collector, with no Anthropic server in the path: each developer's computer connects to the collector itself. The Enterprise Admin Console field that turns this on is **OTLP endpoint**. Filling it in covers metrics and logs. Traces are a separate choice, controlled by the **Export traces** setting, and Claude Code leaves them out while that setting is off.